**Q: I told Opus 5.5 to "avoid a generic look" on a web design and got a different generic look. What should I say?**

Name the specific patterns you don't want. Anthropic describes this outcome in its November 12, 2026 prompting advice for Claude Opus 5.5: in design work, a general instruction like "avoid a generic look" tends to swap one default style for another. Listing concrete things to avoid works better, and Anthropic's examples are a cream background and pill-shaped buttons. A revised request might describe the website you need and then add that it should use neither a cream background nor pill-shaped buttons.